The proxy listener on port 8080 of a Claude Platform MCP tunnel (research preview) is a plaintext WebSocket listener, and TLS takes place inside the WebSocket stream. For that reason this command fails with `wrong version number`:

```bash
curl https://<proxy>:8080
```

The failure is expected. To verify the tunnel, go through a Managed Agent or the Messages API instead.